A developer helping a florist automate her back office keeps watching calls to outside services fail on the first try, even though the parameters look right. She wonders whether the services are broken.

Anthropic's small-business plugin, in the GitHub repository anthropics/knowledge-work-plugins, has a file for this problem: `small-business/shared/connector-call-shapes.md`. It is a table, shared across the whole plugin, of calls to connectors (links to tools such as Gusto, HubSpot and Intuit QuickBooks) that fail on the obvious parameter shape and work with the right one. The file is explicit that "None is a bug": each row records a shape the connector requires and the tool description does not make obvious. Because the failure is predictable, the file tells Claude to read a connector's row before making the first call to that connector.